**Briefing: how tres-invoice-bill-matching avoids acting on assumptions**

The tres-invoice-bill-matching skill, part of the TRES Finance plugin for Claude Code, links ledger transactions to invoices and bills in an ERP (enterprise resource planning system) through the TRES GraphQL API. Its instructions tell Claude to check three things instead of assuming them.

**The schema.** Field names, enum values (the fixed lists of allowed values) and argument shapes can drift. When a query or a mutation, which is an operation that changes data, fails with "unknown field" or "invalid enum", Claude is told to call one of the following and adjust, rather than guess:

```
introspect(<TypeName>)
build_query(<operationName>)
```

**The rows that the API returns.** The skill confirms an ERP connection by running this query:

```graphql
query { integration(first: 50) { results { id integratedApp isErp connectionStatus companyName } } }
```

Not every result counts as a connection. A row qualifies only when `isErp == true` and `connectionStatus == "ACTIVE"`. The API occasionally sends back a null row, so entries with an empty `integratedApp` are disregarded.

**The records about to change.** Under its "read before write" rule, the skill has Claude retrieve the current state of three objects before any change summary is displayed: the transaction, the invoice or bill, and the payment account. The skill accepts the extra time that this costs, stating that "Surprises are worse than slow."